A litigation attorney at a furniture manufacturer has finished reviewing a letter from a distributor demanding payment. She has a written analysis and a recommended response, and she wants to know where the letter goes next in her files.

The `demand-received` skill, part of the litigation-legal plugin in Anthropic's claude-for-legal repository, covers this in Step 7 of its workflow, called Hand off. The skill triages inbound demand letters, and at this step it tells Claude to route the letter based on two things: the recommendation from the triage and the user's confirmation. Four paths are available:

1. Create a matter, handing off to `/matter-intake`.
2. Counter-respond with an outbound demand, handing off to `/demand-intake`.
3. Link the letter to an existing matter.
4. Leave it standalone, with no portfolio change.

Since routing depends on her confirmation as well as the recommendation, the attorney chooses which path the distributor's letter takes.